**Claude Opus 5.5 thinking blocks have six other readers**

Claude Opus 5.5's `thinking` blocks, when replayed in a later request, are readable by Claude Opus 5.5 itself and by exactly six other models:

- Claude Fable 5.1 and Claude Mythos 5.1
- Claude Fable 5.2 and Claude Mythos 5.2
- Claude Opus 5.6 and Claude Sonnet 5.6

A switch to any of them preserves the reasoning, and the Claude API response shows `input_transformations` as `[]`. Every other model gets the request without those blocks, which are dropped as `model_binding_mismatch` while the call still returns 200.